A script that maps Claude Platform workspace IDs to names from Admin API results may find one ID it cannot match. A person checking the **ID** column on the Claude Console page `platform.claude.com/settings/workspaces` would see that `wrkspc_` value, because the page also covers the organization's default workspace. List Workspaces omits that entry by default. To have it returned, the script must pass `include_default=true`.